**Two approvers, or one when Claude's review passes**

To make pull requests need two people by default but only one after a passing review from Claude, a repository needs just two rules. The first matches every file and carries an `override`, and the second holds `.claude/` directories at two people:

```yaml
# .claude/approvals.yml
version: 1
mode: observe
rules:
  - purpose: "A change takes two people. When Claude's review passes, one is enough and Claude approves."
    paths: ["**"]
    verdict: { claude: comments, seats: 2 }
    override:
      - { if: "claude/code_review = pass", verdict: { claude: approves, seats: 1 } }
  - purpose: "A change in a .claude folder takes two people."
    paths: ["**/.claude/**"]
    nested: inherit
    verdict: { claude: comments, seats: 2 }
```

This file is the Claude Approvals starter policy. Its requirements take hold only after enforcement, which means removing the `mode: observe` line.